A mentor for a high-school robotics team maintains a plugin for the students' code editor. Each season she converts motor settings from YAML to JSON by hand, then nags everyone to comment their functions.

Claude's text editor tool covers these chores. It can be built into an IDE or other development tools, used to convert files from one format to another, and placed in workflows where Claude documents code automatically. Her plugin declares it in a Messages API request's `tools` array:

```python
{
    "type": "text_editor_20250728",
    "name": "str_replace_based_edit_tool",
}
```

Because the tool is client-side, the plugin runs each command. For the conversion, Claude can `view` the YAML file and `create` the JSON one. For documentation, it can add docstrings with `insert` or `str_replace`. Prompts work better with explicit paths, such as "Convert config/motors.yaml to config/motors.json."